Scores of 0.10 or below on the three-program mean of ipSAE, an interface-confidence measure, went to three proteins already known to bind PD-L1 when the Binder Gauntlet screen was back-tested. Durvalumab's single-chain variable region gave 0.08 with the heavy domain first and 0.01 with the light domain first; atezolizumab's gave 0.05 and 0.07 in that same order. The highest of the three, at 0.10, was the single-domain antibody KN035.